**Q: We're close to launching a tool that has Claude summarize documents. The prompts and scores look fine. Anything non-technical left on the checklist?**

One item remains. The final best practice in the Claude Cookbook guide "Summarization with Claude" (August 2024) is to consider the ethical implications and limitations of AI-generated summaries. It sits in the same list as clear prompts, examples and regular evaluation, so it belongs in the work of building the system. Good scores do not remove the limitations. The guide notes that traditional metrics such as ROUGE scores are limited in capturing coherence, factual accuracy and relevance, and that summaries are not benchmarked against 100% accuracy. It describes Claude's speed as freeing people to spend their time on the real decision making.